**An open-source skill we pull from GitHub got a fix last week, but rerunning `ant apply` doesn't bring it in. Did I misconfigure something?**

Your setup is behaving as designed. When a file references a skill by a URL of the form `https://github.com/<owner>/<repo>/tree/<branch>/<dir>`, `ant apply` downloads that directory, uploads it to the Claude API, and pins it to the resolved commit. The commit is recorded in the lockfile, `claude-lock.json`, and later runs keep using it even after the branch moves.

To pick up the fix, ask the `ant` CLI to re-resolve skills referenced by GitHub URL:

```bash
ant apply --upgrade
```

Commit the lockfile afterward so later runs use the new pin. For a private repository, set `GITHUB_TOKEN`.